# Bug hunt: two flaws in a streaming chat function

The Python function below serves many separate conversations. It relies on client-side fallback, the beta Claude SDK middleware that resends a refused request to another model, and it has two flaws.

```python
from anthropic import Anthropic, BetaFallbackState, BetaRefusalFallbackMiddleware

client = Anthropic(
    middleware=[BetaRefusalFallbackMiddleware([{"model": "claude-opus-4-8"}])],
)

def reply(messages):
    state = BetaFallbackState()
    with (
        state,
        client.beta.messages.stream(
            model="claude-opus-5-5", max_tokens=1024, messages=messages
        ) as stream,
    ):
        for text in stream.text_stream:
            print(text, end="", flush=True)
    print("\nServed by claude-opus-5-5")
```

**Flaw 1: a new state on every turn.** `BetaFallbackState` remembers the model that took over after a refusal, so that later turns skip the one that declined. The rule is one object per conversation, used on all of that conversation's requests. Here the object is discarded after each call.

**Flaw 2: a hard-coded model name.** After a handover, a different model has answered. The real name comes from the final message, through `stream.get_final_message()` and `response.model`.

```python
def reply(state, messages):
    with (
        state,
        client.beta.messages.stream(
            model="claude-opus-5-5", max_tokens=1024, messages=messages
        ) as stream,
    ):
        for text in stream.text_stream:
            print(text, end="", flush=True)
        response = stream.get_final_message()
    print("\nServed by", response.model)
    return response
```

The caller now creates `BetaFallbackState()` when a conversation starts and stores it with that conversation. `reply` receives the state, but the SDK call doesn't: in Python the state is entered as a context manager, alongside the stream in the same `with` statement. Returning `response` lets the caller inspect the stop reason, which is necessary because some refusals aren't retried in a stream.